**First step before bringing your own certificates to an MCP tunnel**

You may choose to supply your own CA or your own server certificate for an MCP tunnel in Claude Enterprise. Before doing the certificate work on Docker Compose, find out whether a setup token exists for that tunnel. If it does, start by having an Owner revoke it under **Setup tokens** on the tunnel's page. Then check which CAs the tunnel lists, since revoking a token leaves in place any CA that it added. Certificate setup follows only after the setup token is revoked and that check is complete.